Twenty groups per page is what a Claude Enterprise organization gets by default when it lists its RBAC (role-based access control) Groups through the Claude API. To get as few as `1` or as many as `1000` in a single response, add the optional `limit` query parameter to the beta endpoint `GET /v1/organizations/rbac_groups`, which is available to Claude Enterprise organizations alone. The largest allowed page looks like this:

```bash
curl "https://api.anthropic.com/v1/organizations/rbac_groups?limit=1000" \
    -H 'anthropic-version: 2026-10-21' \
    -H "Authorization: Bearer $ANTHROPIC_API_KEY"
```